During a design review held on her studio's own website, architect Ingrid watches the picture lose sharpness the moment a contractor switches on his camera. She and her client had clear video until then, and she asks her developer whether something broke.

The behavior matches a documented limit of the Zoom Meeting SDK for Web, which embeds Zoom meetings in web applications. The Meeting SDK web reference in the Zoom plugin for Claude gives three resolution tiers. Calls that are 1:1 reach up to 1080p, small groups of 2-4 reach up to 720p, and larger meetings are adaptive. It also states a key limitation: if a third participant turns video on, quality reverts to standard definition. The contractor was the third person on camera, so the drop Ingrid saw is the one that this limitation describes.